**Our Agent Proxy Secrets are unreadable to other workloads. Is that enough to run it in a pod? We deploy images by tag, and a deployment account can exec into most namespaces.**

Not yet, because nothing else may be able to change the proxy either. For the self-hosted Agent Proxy for Claude Code (public beta) in Kubernetes, pin its images by digest. Other than the cluster's own controllers and administrators, no workload, account, or identity that one of them can obtain may alter the proxy's workload, config, Secrets or service account. They also must not be able to start pods, or exec into them, in the proxy's namespace.

Confirm this before any key goes into a Secret. Otherwise, use a VM and keep the Agent Proxy key out of that cluster.